In Anthropic's Python SDK, `parse()` on `client.messages` is the recommended method for JSON outputs, the Claude Platform feature that makes a reply follow a schema. It accepts a Pydantic class through `output_format`, and the resulting object is read from `response.parsed_output`. The class below declares three strings and one boolean.

```python
from pydantic import BaseModel
# ...

class ContactInfo(BaseModel):
    name: str
    email: str
    plan_interest: str
    demo_requested: bool

client = Anthropic()

response = client.messages.parse(
    model="claude-opus-5-6",
    max_tokens=1024,
    messages=[{"role": "user", "content": "Extract the key information from this email: John Smith (john@example.com) is interested in our Enterprise plan and wants to schedule a demo."}],
    output_format=ContactInfo,
)
print(response.parsed_output)
```